`role: "system"` messages appended to the history carry per-model instructions in a multi-model route on the Claude API, along with anything else that must change mid-conversation. Appending leaves earlier content intact, so preserved `thinking` blocks stay valid. The text should say that these instructions replace the last model's. There is an exception for routes that switch inside a tool loop: Claude Sonnet 5.5 can ignore such messages there, so put each model's instructions, labeled, in the shared `system` prompt instead.